A developer working on a GitLab merge request (MR) who is unsure how to cache an API call can ask in the MR discussion itself. Posting `@claude suggest a concrete approach to cache the results of this API call` gets more than advice: Claude proposes the changes, writes code with appropriate caching, and updates that MR. This kind of implementation help comes from Claude Code GitLab CI/CD, a beta integration that runs Claude Code in GitLab pipeline jobs, provided the project has enabled triggers for `@claude` mentions.